**The life of a column in Anthropic's Claude Tag analytics setup**

Following one warehouse column through its stages shows how Anthropic's data team, as of August 2026, governed the data behind its Slack analytics agent.

**Before the column exists.** The foundation is already in place. The team said that a governed semantic layer, skill files encoding its analytical conventions, and an evaluation suite had enabled Claude to answer analytics questions with ~95% accuracy. That earlier effort focused on Claude Code, the primary development surface for Anthropic's data scientists and data engineers.

**The column lands.** Anthropic maintains a data catalog with column-level lineage, so each column's origin and downstream flow is known. Claude scans the new column and flags it for human review if it looks like personally identifiable information (PII).

**The column is classified.** A human applies the classification in the column's metadata. Lineage then propagates the label to derived tables. This step is needed even for curated tables, because governed data isn't automatically PII safe.

**The agent queries the table.** Claude Tag's service account can read the table only if it is one of the semantic layer's output tables or the curated marts feeding them, and not a raw event stream, staging schema or personal sandbox. The account holds no PII clearance, so the warehouse's column-level access controls make a PII column invisible to the agent while the table stays queryable.

**The column is renamed.** A rename is one of the data model changes that can occur several times a day. The team says each must land in a skill file, the markdown instructions Claude reads, in relatively short order. Otherwise the agent works from an old copy and gives an outdated answer with full confidence.